**Q: I've wired up plenty of backend services, but never Amazon Bedrock. When my server asks Claude for a reply there, what information goes into the request? Only the text the person typed?**

The text is one of two things the request includes. When the Bedrock client on your server makes a request to AWS Bedrock, it sends the user message and a model ID. The user message is the text submitted through your chat interface, for example "Define quantum computing". The model ID identifies the model that will process that message, like Claude Haiku or Claude Sonnet. With both in hand, the chosen model generates text, which AWS Bedrock returns to your server as an assistant message.